**A teammate sent me a project ID starting with `chan_`. Is that valid for tagging?**

*Every project tag sample I've seen uses `claude_proj_`, so I figured they copied the wrong thing.*

It's valid. A `chan_` ID belongs to a claude.ai project in the new projects experience, where the project is one ongoing conversation in which Claude coordinates related work. Anyone who can open the project can copy the ID from its URL: take the part after `/project/` and stop before any question mark. The project tag endpoints of the Admin API (beta, for Claude Enterprise organizations) accept it in the same place as a `claude_proj_` ID. In the Python SDK, that is the first argument:

```python
import anthropic

client = anthropic.Anthropic()

project_id = "chan_..."  # copied from the project's URL
project_tags = client.beta.organization.apps.projects.tags.retrieve(project_id)
```